Estate Brief and Tax Brief are the two brief-building uses of the Financial Advisors plugin on the Claude marketplace, and its listing gives each an example prompt with a sample client name. For Estate Brief, the prompt is "Summarize the Johnson family's estate documents before their annual review". For Tax Brief, it is "Put together a year-end tax brief for the Martin household".